The Claude Desktop app provides the full Claude Cowork experience, in which Claude can also use local files and the browser. From web and mobile, four capabilities work only through it: local file access, local connectors (including plugins with local MCP servers), browser use, and computer use. The app must be open on the machine for these to work, even when the session runs in the cloud.